**Self-hosted runner: git reads without workspace trust**

The Claude Code self-hosted runner received a breaking change in version 2.1.353, released December 18, 2026. Git reads made without workspace trust began to fail on a split index, and they refused to search submodules. A split index is undone with this command:

```
git update-index --no-split-index
```